A 3D-printing farm's Ruby agent tells `claude-opus-5-6` that a print is underway and reports the outcome much later. By then the server may have forgotten the conversation, and the developer is sketching code to merge the "still going" note with the final report before everything is re-sent.

No rewriting happens in the SDK thread helper for message threads (beta). These are async tools: the first report is a `tool_result` block with `status: "running"`, and the outcome is a later block for that call. When a continue request returns `thread_not_found`, the helper replays the full conversation in a new create request and resends both kinds of block as the application sent them.

The case that needs code is different. If `send_message()` fails before a response starts, for example with an API error, the helper drops the messages given to that call, so the agent must send the report again.